**Worked example: a correct pH answer that took 16 tool calls**

One task in the sample report of the Claude Cookbook "Tool evaluation" notebook (September 10, 2025) reads: "Calculate the pH of a solution with a hydrogen ion concentration of 3.5 × 10^-5 M. Round to 2 decimal places." The notebook's Python agent loop is configured with `claude-sonnet-4-6`, and the tool under test was a sample `calculator` that evaluates an `expression`.

The formula is pH = -log10([H+]), so the agent first tried `log10`, `ln` and `log`. All three produced errors because the calculator did not define them. It also lacked `round()`, `int()`, `sum()`, `std()` and `math` library functions, which caused errors in other tasks.

The agent then worked through the logarithm by hand:

1. pH = -log10(3.5 × 10^-5) = -(log10(3.5) - 5)
2. The known approximation log10(3.5) ≈ 0.544 replaces the missing function.
3. pH ≈ -(0.544 - 5) = 4.456
4. Rounding to two places gives 4.46, matching the ground truth.

Comparable workarounds solved the standard deviation task. The agent split it into basic arithmetic for the mean and variance, took the root with `(57.95918367346939)**0.5`, and rounded 7.61309291112813 to 7.61 manually.

In its pH feedback, the agent said that the error messages indicated missing functions without offering alternatives or guidance on supported syntax, and it asked for messages that suggest correct syntax.

The ✅ mark conceals this effort. The pH task used 16 calculator calls over 38.37s, the standard deviation task 10 calls over 28.69s, and a sphere surface-area task 7 calls over 20.41s. All three were correct, so call counts and durations belong next to accuracy when judging a tool.